**Q: Do progress updates and delayed results from async tools count as rewriting history? I rely on both prompt caching and preserved thinking.**

No. On the Claude Messages API, running results (which report a call still in progress) and late results (which arrive later in the conversation) are new content at the end of the conversation. They therefore pass the prefix check that preserved thinking applies to earlier content.

Prompt caching benefits from the same placement. A late result goes at the end of `messages`, so it usually changes nothing that is already cached. "Usually" matters here: a late result can invalidate part of the cache when it comes after an empty response, after a response that you left out, or right after a response that ends at a `compaction` block.